No separate switch has to be flipped before an agent in Claude Managed Agents can retrieve a page or PDF from a URL. Adding the agent toolset is enough, because the capability ships inside that toolset and starts out active. A developer looking for the enabling step they know from the Messages API will find that web fetch is already on by default here.